Sometimes the GitHub connection in Claude reads as connected while one organization's private repositories are missing from the list. The connection may be working fine, with GitHub itself hiding those repositories because the user hasn't yet authorized the Claude app for that organization. Every user has to complete this authorization individually, and a banner in the repository picker prompts for it if Claude recognizes the situation. The possible cause is that the organization requires single sign-on (SSO).